**Q: My research skill gave me a Word document in Cowork, but in Claude for Excel the same skill produced data breakdowns. Is it broken?**

That's expected behavior. Claude adapts a skill to the surface it's in, meaning the app where you're working. A research skill may produce a Word document in Cowork and detailed data breakdowns in the Excel add-in, so identical output everywhere isn't something to count on. Some skills may also work better on one surface than on others.

There is also an option that spans apps: if you let Claude work across apps, Claude can orchestrate another app to apply the skill.